**Glossary: the vocabulary of Claude API cost optimization**

**Cost per completed task.** The unit in which Claude API spend is optimized. Cost per token is the wrong unit, because it says nothing about whether the work got done. Any judgment about cost is made with quality in view at the same time.

**Lever.** A change that lowers spend. Every lever is either a free win or a tradeoff.

**Free win.** A lever that reduces the bill with no loss of output quality. There are five:

- prompt caching
- input-token hygiene, which includes a prompt audit
- loop hygiene
- output-token hygiene
- batch processing

**Tradeoff.** A lever that pays for savings with intelligence. There are four:

- budgets
- effort
- model choice
- multi-model architectures

Each of the four alters what the model is able to do. Pushing one too far loses quality that no free win would have put at risk.

**Order of levers.** The rule that free wins are applied first and tradeoffs last. A team that lowers effort while its requests are still uncached has risked quality before collecting the savings that carried no such risk.

**Eval.** The project's own check on the quality of its model outputs.

**Hillclimb.** The method that becomes available once an eval exists. The team makes a single change, runs it against the eval, and either keeps it or reverts it before trying the next one.